"PART 3: DATA REFERENCES & RESOURCES" is the last part of the skill template that Anthropic printed in the appendix of "How Anthropic enables self-service data analytics with Claude", an article dated June 3, 2026. The template is a set of instructions for an analytics agent querying a data warehouse, with bracketed placeholders for the specifics. Part 3 follows "PART 1: MUST KNOW" and "PART 2: HOW TO DO" and holds two sections. Knowledge Base Navigation comes first and lists the business domains with their reference files. The Troubleshooting Guide comes second.